**Q: I assumed the Claude Cookbook's VectorDB search always hands back exactly five examples. Is that right?**

Five is the maximum by default, and you may get fewer. In the Python guide "Classification with Claude", the signature is `search(query, k=5, similarity_threshold=0.75)`, and an example is returned only if its similarity is at least the threshold. The method embeds the query with VoyageAI's `voyage-2` model, then scores and ranks the stored training embeddings:

```python
similarities = np.dot(self.embeddings, query_embedding)
top_indices = np.argsort(similarities)[::-1]
```

It goes through those indices from most to least similar and collects up to `k` qualifying matches. Each result is a dict with `metadata` (the original training item) and `similarity` (its score). If the database holds no embeddings, `search` raises a `ValueError` with the message "No data loaded in the vector database."